For a seminar paper, a business school student is asking whether households will end up relying on a single do-everything digital helper or on several narrower ones. She needs a stated position from someone who is building such a product.

Aaron Dignan, VP of Product & AI at Rocket Money, offered one in Anthropic's case study on Rowan, the company's personal finance agent built on Claude. "Our hypothesis is that people will eventually hire a handful of specialized agents for the major roles in their life, not one agent for everything," he said. An agent here means AI that does work on a person's behalf. Dignan called this a hypothesis, so the student should cite it as Rocket Money's expectation about the future, not as a measured result. Dignan grounded it in the view that specialization delivers a high quality experience, which is why Rowan sticks to money.